A head of R&D at a mid-sized biotech has been asked how the company will bring an AI analysis tool to its scientists. She is unsure whether to start everywhere at once or with a single team.

Anthropic's Claude Science product guide offers an adoption roadmap with three phases, which it says most successful rollouts will follow. First, the team lays the foundation, which includes IT and data-governance review and picking champion groups. Second, it runs a pilot inside one or two computational groups. Third, it scales out across R&D.

Her document-heavy departments are not a separate fourth phase. The roadmap has the document-facing Claude surfaces, Claude Cowork and Microsoft 365, coming online alongside the rollout as adjacent functions ask for them. Her plan therefore starts small, with one or two computational groups, and widens after the pilot.